**Q: The workspace ID in my header is correct and I'm in that workspace, yet Messages calls to the Claude API return 403. Isn't membership enough?**

Membership alone doesn't settle it, because the role matters. When the `anthropic-workspace-id` header names a workspace in which the API key's owner holds a role that doesn't allow the request, the Claude API returns a 403 `permission_error`. The message reads something like `The account linked to this API key does not have permission for this endpoint.` Workspace User and Workspace Billing are two examples of roles that can't send Messages requests. Check which role the key's owner has in the workspace you named.